**Q: We want to block one Claude model across our Claude Desktop on 3P fleet without rewriting our model list. Is there an off switch?**

Yes. Claude Desktop on 3P (third-party) has a managed-configuration key called `deniedModels`, shown in the app as "Disabled models". It is a string array, available since version 20.10192.0. Any model named in it is turned off, even when your `inferenceModels` list (the models shown in the picker) includes it. Everything else stays available, including new models.

```json
{"deniedModels": ["claude-opus-5-5"]}
```

Three places fall outside its reach: the Microsoft 365 add-in, Claude Code run in a terminal, and sub-agents where an SSH host starts Claude Code through its own launcher.